**Q: For our internal admin page it would be lovely to show the most recently edited Claude Tag Bundles at the top. Is there a sort option I've overlooked?**

You haven't missed one. The Claude Tag API, which is in beta and available only to Claude Enterprise organizations, returns every list in a single order: newest first by creation time. The field is `created_at`, spelled `createdAt` in the Java and PHP SDKs and `CreatedAt` in C# and Go. No other order can be requested, for Bundles or for any other list.

The first item is therefore the most recently created one, which need not be the most recently edited. If your page needs a different order, fetch all the pages and arrange the results in your own code.